# Troubleshooting Claude API file uploads

This entry covers `POST /v1/files`, the Claude API's Upload File endpoint, which takes a `multipart/form-data` body and answers with a `FileMetadata` object for the stored file.

**The upload fails with HTTP 400.** Look at `error.details.error_code` in the response body. Five codes listed for this endpoint share status 400, so the status alone does not tell them apart:

- `claude_code_key_creator_not_member`
- `cmek_key_disabled`
- `cmek_key_network_blocked`
- `organization_on_hold`
- `storage_quota_exceeded`

A failure can also fall outside this list, because any method of the API can return its general HTTP errors.

**The directories are missing from the stored name.** This is expected. The endpoint keeps only the final path component of the form part's `filename`, so `invoices/march/total.pdf` becomes `total.pdf`. As a result, two files from different folders can end up with the same stored name.

**The stored name begins with `unnamed`.** The form part had no `filename`, or an empty one. In that case the Claude API substitutes `unnamed`, followed by the extension for the stored `mime_type` when that extension is known. Set a non-empty `filename` on the part to get a meaningful name.

**A file's contents are no longer available.** Check whether the upload included `expires_in_seconds`. That optional form-data parameter counts seconds from upload, and when the time is up the file expires and its bytes are permanently unavailable. When choosing a value for a new upload, stay within the allowed range: the minimum is 3600 (one hour) and the maximum is 7776000 (ninety days).